**What counts as proof that a Claude Enterprise MCP tunnel works? My manager wants evidence before we announce it. The tunnel stack runs on Docker Compose.**

The proof is a log line from a real tool call. Have an organization member use one of the tools on the tunnel's custom connector in claude.ai, then read the log of `mcp-proxy`, the tunnel stack's proxy, within 2 minutes:

```bash
docker compose logs --since 2m mcp-proxy | grep "request completed"
```

Your evidence is a `request completed` line that has the connector's hostname in `request_host`, matches the time of the request, and shows `status` `200` or `202`. Either status means that the tunnel works. Only this tool call proves that the tunnel domain and the certificate are correct.